Just one granular OAuth scope is recorded for prospects in Zoom's auto dialer product: `zoom_auto_dialer:update:prospects:admin`. It is an update scope carrying the `:admin` suffix, and nothing else accompanies it. The entry appears under the headings Zoom Auto Dialer and Prospect Management in `skills/oauth/references/granular-scopes.md`, the endpoint-to-scope reference of the Zoom plugin found at `partner-built/zoom-plugin` in the anthropics/knowledge-work-plugins GitHub repository.